**Decision guide: changing a static bearer credential in `anthropic_beta_vault_credential`**

In the Anthropic Terraform provider (public beta), `anthropic_beta_vault_credential` manages a credential stored in a vault. Its `auth.static_bearer` block offers three optional arguments, `mcp_server_url`, `token_wo` and `token_wo_version`, and the effect of an edit depends on which one is touched.

**The credential should point at a different MCP server.** Edit `mcp_server_url`, the sensitive String holding the URL of the MCP server that the credential authenticates against. Expect a replacement: this argument cannot be updated in place, so Terraform destroys the resource and re-creates it.

**The server is the same but the token is new.** Update `token_wo` and change `token_wo_version` too. Terraform never stores `token_wo`, so an edit to the token alone is invisible to it. The version argument is a Number that can start at any value, and changing it sends the configured `token_wo` to the API as an in-place update. The number itself is never sent to the API.

**The credential already exists and Terraform should manage it.** Import it with `terraform import`, passing an ID in the form of vault ID, slash, credential ID:

```shell
terraform import anthropic_beta_vault_credential.example_beta_vault_credential '<vault_id>/<credential_id>'
```

| Goal | Action | Result |
|---|---|---|
| New server URL | Change `mcp_server_url` | Resource destroyed and re-created |
| New token | Change `token_wo` and `token_wo_version` | Token sent to the API in place |
| Manage an existing credential | Run `terraform import` with `<vault_id>/<credential_id>` | Credential imported into the resource |